**`type` (Claude API computer toolset)**

The computer toolset's `type` tool, listed in the Claude API beta Messages reference, types a string of text on the keyboard. Its input type is `BetaComputerTypeInput`, which has a `text` string field holding the text to type. The tool name `type` appears in the block's `name` field, while the block's own `type` field is `"tool_use"`.

```json
{
  "type": "tool_use",
  "id": "example_id",
  "input": { "text": "hello world" },
  "name": "type",
  "toolset_name": "computer"
}
```